**Getting practice materials that fit a specific case**

Practice tools tailored to one consulting case depend on Claude having that case in front of it. To study the problem, pick out the data points that matter, and assemble useful practice tools, Claude needs the learner's case files. Uploading them, such as a PDF of the practice case problem, supplies the required context for case interview practice with Claude.